**When Telegram plugin files are absent**

On a setup where the Telegram plugin's server has never run, the channels directory may not be there at all. The `/telegram:configure` skill in Anthropic's claude-plugins-official repository counts that absence as an unconfigured state and reports no error for it. With no policy file, the direct-message policy is `dmPolicy: "pairing"` and the allowlist of permitted senders is empty. The policy file in question is `access.json`, and its companion in the state directory is `.env`, where `TELEGRAM_BOT_TOKEN` is stored.